**Q: An older guide says prompts I create in the Claude Console start at temperature 0, unlike the API. Should I still expect that mismatch?**

The guide predates a fix. On February 24, 2025, Anthropic changed the default temperature for new prompts in the Claude Console from 0 to 1. The reason given was consistency with the default temperature in the Claude API, so after that date a newly created Console prompt started from the same value as the API default.

One exception applies. The change left existing saved prompts unchanged, so a prompt saved before February 24, 2025 kept the temperature it already had. When you compare an old saved prompt with API output, check its temperature setting first.